The close-month skill in Anthropic's small-business plugin places a hard gate between closing the books and refreshing the cash forecast. Claude is told not to start the forecast until the owner has signed off on the close. If flagged items remain open, Claude is to name them and ask whether to forecast anyway. The skill explains that a forecast built on uncategorized transactions is built on a guess, and the owner deserves to know which they are getting.